Can more than one script use the shell in Claude Managed Agents (beta)? Yes, in a session where the agent makes its tool calls from scripts, several of those scripts can use the shell. This way of calling tools applies to one kind of session in particular, namely a session with async tools.